`user:write:assistant`, `user:read:list_assistants` and `user:delete:assistant` are the granular OAuth scopes for adding, listing and deleting a Zoom user's assistants, and the delete scope covers removing one assistant or all of them. Schedulers are listed with `user:read:list_schedulers` and deleted, singly or all together, with `user:delete:scheduler`. The scopes reference in the partner-built Zoom plugin for Claude (anthropics/knowledge-work-plugins) gives each scope in unsuffixed, `:admin` and `:master` variants.